**Q: I set `max_tokens` low so Claude would know to wrap up quickly, but my answers stop mid-sentence. Bug?**

That is the expected behavior. On the Claude API, `max_tokens` is a hard ceiling on the tokens generated in a single response, and the model never sees the value you set. It cannot plan a shorter answer around the limit. When generation reaches the ceiling, the response is cut off mid-thought and comes back with `stop_reason="max_tokens"`.

Check `stop_reason` on the truncated responses to confirm the cause. Then raise `max_tokens` to cover the largest legitimate response plus some headroom. If you want shorter answers, describe the exact output shape in your prompt, ideally with an example.